**Reading a 403 from an installation-setting write**

When a write to an organization-owned Plugin's installation setting is answered with HTTP status 403, the response body's `error.details.error_code` field is the place to look for a specific code. Beyond the general HTTP errors, the Set Plugin Installation Setting endpoint of the Plugins API, used by Claude Enterprise organizations, lists one code of its own for that field. It comes with status 403 and reads `sandbox_egress_restricted`.